# Decision guide: change, clear or remove Claude Tag settings in Slack

Anthropic's beta API offers three write operations on Slack channels and workspaces that are already set up for Claude Tag:

```
POST   /v1/organizations/claude_tag/slack_workspaces/{id}
POST   /v1/organizations/claude_tag/slack_channels/{id}
DELETE /v1/organizations/claude_tag/slack_channels/{id}
```

**To change what a workspace stores,** use Update Slack Workspace. Send only the settings to alter; any left out are unchanged.

**To change what a channel stores,** use Update Slack Channel, which is partial in the same way. It returns 400 for a group direct message, which takes no settings.

**To go back to an inherited value,** send the setting as null in either update. Null clears it, and the channel or workspace inherits it.

**To change several settings together,** put them in one update. When any value is refused, no setting in that request is stored.

**To delete what Claude Tag holds for a channel,** use Remove Slack Channel. Stored settings and Bundle Targets go immediately. Sessions and their transcripts, memory, routines and the artifacts published from the channel follow in the background. None of this can be restored, and the Slack channel and its messages are untouched.

**To keep Claude out of a channel,** do not rely on removal. It deletes the channel's own `enabled: false` along with its other settings. The channel then inherits again, and Claude's next use of it can set it up anew with a new identifier.